**A leftover `/workspace` volume and other remains of a removed session**

A `/workspace` volume that is still present on Kubernetes, an entry in a memory store, a database backup, an exported log or trace: any of these can outlast a session on a self-hosted Claude Managed Agents server. The session's ID is kept by the server as well. These remain because deleting a session through the API clears only the session and its history from your database. That operation can also be refused while the session is still running.